**I'm about to add our authorization server as the first item in `networkPolicy.egress.mcpServers` for a Claude Enterprise MCP tunnel. Our MCP servers run as pods in the same namespace and were never listed. Safe?**

Not as a single entry. While that list is empty, the Helm chart's egress policy has a default rule that allows all pods in the release's namespace. The first entry you add ends that rule, so your unlisted MCP servers would no longer be covered by it. Add them to the list together with the authorization server.

You do need the entry: with the egress policy on, the authorization server has to appear in `networkPolicy.egress.mcpServers` in addition to having a route. It's a top-level chart value, so it doesn't go under `gateway.config`.